A release manager at a logistics company must decide what "good enough to merge" means for thousands of agent-written changes to a routing system. She wants checks that her existing tests and benchmarks can run.

Anthropic's September 23, 2026 article "How to prepare for AI-driven code modernization projects," by Jonah Ezekiel and Lexie Tonelli, calls this set of conditions the certificate, which every modernization change must meet. Its contents depend on the target, but it usually draws from a list that includes four test-based conditions: the original test suite passes, Claude-authored tests written during the modernization all pass, test coverage meets an agreed threshold, and performance benchmarks stay within an agreed bound. Each condition should be checkable without a human in the loop, so the agentic workflow can iterate on a change until it passes, or flag it for human review if it can't.